Approving MCP servers one host at a time is the recommended practice for a `limited` environment in Claude Managed Agents (beta). For each server you operate or trust, enter its host in `allowed_hosts`. Be aware of the side effect: code in the sandbox can then reach that host too, even though the MCP connection itself comes from Anthropic's servers. The switch to leave at its default, off, is `allow_mcp_servers` (Java: `allowMcpServers`; PHP: `allowMCPServers`; C#: `AllowMcpServers`; Go: `AllowMCPServers`).